Alerts for new court opinions or docket updates are handled by four tools in a Free Law Project plugin for Claude. A docket alert is started with `subscribe_to_docket_alert` and ended with `unsubscribe_from_docket_alert`, while a search alert is made with `create_search_alert` and removed with `delete_search_alert`. These four are part of the 14 tools listed for CourtListener in the Claude marketplace.